**32000 Hz PCM audio from a Zoom Video SDK session on Windows**

A sample rate of 32000 Hz and either 1 or 2 channels are the values the Zoom plugin for Claude notes for mixed raw audio in the Zoom Video SDK on Windows. They are read in `onMixedAudioRawDataReceived(AudioRawData* data)` with `GetSampleRate()` and `GetChannelNum()`, while `GetBuffer()` and `GetBufferLen()` supply the PCM data and its length. Audio can be captured as a mix of all participants or separated per user, and both appear in Zoom's official sample VSDK_getRawAudio.